Months ago, a real estate agent let Claude operate her computer and found that she had to sit back while the pointer moved on its own. Now she sees two choices in the Claude Desktop settings and wants to know which one matches what she remembers.

What she used before is now called Full control mode. Until Anthropic introduced Background mode on September 2, 2026, Claude's computer use took over the user's screen, mouse, and keyboard. That behavior remains under the new name, Full control. The other choice, Background mode, is in beta on Pro and Max plans and lets Claude use Mac apps while she keeps working in another window. Computer use is set up under Settings > General > Computer use.